# Timeline: how an Anthropic telemetry destination's timestamps move

The `anthropic_beta_telemetry_destinations` data source in the Anthropic Terraform provider (public beta) returns one item per telemetry destination, an endpoint that receives traces. Every item carries the read-only attributes `id` (`tdst_...`), `display_name`, `created_at`, `updated_at`, `endpoint_url`, `header_names`, `state`, `traces`, `workspaces` and `delivery_health`. This illustrative sequence follows one destination.

1. **Creation.** `created_at` records the time. If no name was set, `display_name` is null. Under `delivery_health.traces`, `last_success_at`, `last_error` and `last_error_at` are all null, since nothing has succeeded or failed.

2. **First successful delivery of spans.** `last_success_at` gets a value. `updated_at` stays put, because it tracks the last change to configuration or state and ignores changes to `delivery_health`.

3. **First failed delivery.** `last_error` receives a message about the failure and `last_error_at` receives its time. These two always change together.

4. **Another success.** `last_success_at` moves past `last_error_at`, which shows that a delivery succeeded after the failure. The error message and its time remain.

5. **An update sets a header to the value it already had.** `updated_at` changes. Any update that sets a header value moves it, whether or not the value differs.

6. **A single workspace is added to or removed from the destination's list.** `updated_at` does not change.

7. **An update changes the workspace list.** This time `updated_at` does change.

8. **The destination's state changes.** `updated_at` records the time, as state changes count alongside configuration changes.